In-house counsel who want a reply to an incoming demand letter drafted in Anthropic's litigation-legal plugin, from the claude-for-legal repository, get that draft from the `demand-draft` skill. The earlier work of reading the letter and weighing response options ends once a triage decision is reached, with no response sent. The skill that does this earlier work and halts at the triage decision is `demand-received`.